New commits to a plugin listed in Anthropic's directory get noticed in three ways. The directory looks at the plugin's tracked branch on a schedule. A developer can also trigger a check at once with **Check for new commits** on the plugin's page in the developer portal (claude.ai/directory/manage). The third way checks on each push and has to be configured: for a plugin already submitted, **Set up** under **Updates** on the **Settings** tab configures it. That mechanism is the GitHub push webhook.